A question for the MCP Governance Working Group should not be posted in the specification repository's GitHub Discussions, which are reserved for meeting notes; the `Meeting Notes - Governance WG` category is planned for creation as the charter is set up. Since this Model Context Protocol group runs no office hours, open questions go to the project-wide office hours held by Core Maintainers or to the Discord channel `#governance-wg`.